Three tools come with the Claude marketplace connector for the US National Provider Identifier (NPI) Registry. Their names end in the words lookup, search and validate, and the exact identifiers are `npi_lookup`, `npi_search` and `npi_validate`. The product that supplies this set is the NPI Registry Connector, which Claude users can find listed in the marketplace as "NPI Registry".